**Rebuilding `messages` after a four-message compaction**

*I sent user 1, assistant 1, user 2, assistant 2 and got a summary block. The user has typed a third message. What exactly does the next array hold?*

Two things: the block, then user 3. On-demand compaction (beta on the Claude API, header `compact-2026-09-04`) returns a `compaction` block that takes over from the messages it summarizes. Remove all four originals, place the returned assistant message with the block first, and add the new turn after it:

```json
[
  {"role": "assistant", "content": [
    {"type": "compaction", "content": "Summary of the conversation: ...", "signature": "EuYBCkQY..."}
  ]},
  {"role": "user", "content": "Now suggest field names for Ingredient."}
]
```

The strings are abbreviated here; send yours unchanged. This follow-up request needs the same beta header because it carries the signed block.